Months ago, brand designer Elspeth set up her brewery's colors, fonts and buttons at claude.ai/design. Today she starts a mockup of a taproom events page in a regular Claude conversation, opens the + menu to pick that set, and it isn't listed. She considers rebuilding it from scratch.

What she made is a design system, which keeps colors, type and components in one place so that Claude Design can build prototypes from them. A design system made in standalone Claude Design at claude.ai/design doesn't appear in the + > Design system menu until it has been migrated. Elspeth does the migration from the Artifacts page, and the guide Migrate from standalone Claude Design covers it. After that, she can look for the design system under + > Design system again.